Priya's audit script for an e-commerce search tool loops over each workspace, including the default one, and collects that workspace's keys. One key that she knows exists never appears in the combined result.

The missing key is scoped to the organization. In the Claude Admin API, such a key can work in several workspaces, yet no `workspace_id` filter returns it. The default workspace is no exception: filtering by its ID returns only keys scoped to the default workspace. Leaving out `workspace_id` solves the problem, because the list then includes every Developer API key that her credential can list, organization-scoped keys among them. In the Python SDK, one unfiltered call replaces her per-workspace loop:

```python
import anthropic

client = anthropic.Anthropic()

for api_key in client.organization.api_keys.list(limit=10):
    print(f"{api_key.id}: {api_key.name} ({api_key.status})")
```